The owner of a small ceramics studio keeps his books in Xero and wonders whether Claude will keep asking what currency he trades in throughout the close. In Anthropic's Small Business plugin, the month-end-prep skill's Xero reconciliation reference tells Claude to read the base currency, the country and the financial year end a single time, at the start of the close, and only if the business context does not already carry them.

The reads are `get_organisation_info` for currency and country and `get_organisation_financial_year` for the year end. They come first because later steps depend on them: how amounts are written in the close packet, the thresholds that are in the base currency, and whether Step 9 offers `/tax-prep`. When the studio's business context already holds these details, the reads are skipped.